**Since this is a beta route, `anthropic-beta` must be mandatory when I get a service account's workspace membership, right?**

It isn't. The Get Service Account Workspace Member endpoint of the Claude API (`GET /v1/organizations/workspaces/{workspace_id}/service_accounts/{service_account_id}`) belongs to the beta organization API, but both of these headers are optional on it:

- `anthropic-version` takes a string, for example `anthropic-version: 2026-10-21`.
- `anthropic-beta` takes an array of AnthropicBeta values.

A curl request that sends only `anthropic-version` and `Authorization` follows the endpoint's definition. Authentication is the part you can't skip: the endpoint requires an OAuth access token with the `org:admin` scope, from `ant auth login --scope org:admin` or a workload identity federation rule, and it does not accept Admin API keys.